To pull up every action that followed from one user request, an organization can stamp the request with a unique identifier, carry it through each resulting agent action, and filter the logs on that chain. Anthropic's Zero Trust guide for AI agents makes these request IDs its Foundation tier of traceability. Following work that crosses agent boundaries takes more: recorded timing and dependencies, visualized request flows, and a standard such as OpenTelemetry. The guide names that step distributed tracing across multi-agent workflows, its Enterprise tier.